# How to Check Claude Science Adoption and Spend in Analytics

Claude Science usage can be tracked in Analytics or, on Enterprise plans only, through the Claude Enterprise Admin API. These steps cover Analytics, where adoption and spend appear on different tabs.

**Open Analytics**

Either route works:

1. Open the user menu and choose Analytics.
2. Go to Organization settings > Claude Science and follow the Monitor usage link, which opens Analytics.

**See adoption and session metrics**

1. In Analytics, select the Claude Science tab.
2. Read the adoption and session metrics shown there for this product.

**See spend**

1. In Analytics, go to the Overview tab.
2. Select Claude Science in the product filter.

**Compare active members across products**

Use the same view as for spend: the Overview tab, with Claude Science selected in the product filter.

**Before quoting the spend figure**

Claude Science now runs in Claude through the Claude Science plugin, and spend is attributed within each reply. After Claude uses one of the plugin's tools or skills in a chat, the remainder of that reply is Claude Science spend. Three things count as Chat or Cowork spend instead: replies that don't use the plugin, plugin use before December 18, 2026, and plugin use in organizations with restrictions such as HIPAA or customer-managed encryption keys. The amount shown for Claude Science should be reported with those exclusions in mind.